**Q: I assumed that opening a listen stream to an MCP server gets me every notification by default and that I filter on my side. Is that wrong?**

Yes, the default is the opposite. SEP-2575 (a Final Model Context Protocol proposal created 2025-06-18) makes each notification type on `subscriptions/listen` opt-in, and the client MUST explicitly request every type it wants. When a field within the required `notifications` object is omitted or set to `false`, the server MUST NOT send that type. A client that sets only `toolsListChanged` to `true` therefore receives no `notifications/prompts/list_changed` messages on that subscription. Later protocol changes do not appear in the SEP, so check the current MCP specification.